The staff at an architecture practice are keen on AI and have finished their training, but results have plateaued. The IT administrator, Wen, hears the same complaint repeatedly: the features shown in training are turned off at work. Management proposes another workshop.

Claude Academy's tutorial "Building AI-fluent organizations" names the missing piece access. In its AI fluency ecosystem, access is what people can use, from the models themselves to the features switched on in the organization. Mindsets (what people believe about AI) and skills (their ability to complete complex tasks with it) can't compensate for missing access, so a workshop won't close this gap.

Access is also the lever an organization controls most directly. Wen can review which models staff can reach and which features are enabled, and take that review to management.